**I'm new to this. How do I actually tell Adobe for Claude what to do, and what kinds of things can I ask for?**

You describe what you want to make or change in your Claude conversation. According to the plugin's listing in the Claude marketplace, Adobe can then help turn ideas, images, videos, and documents into polished outputs. The listing gives four examples of that work: editing multiple photos, creating assets, editing and organizing PDFs, and resizing video. So the starting point can be something you already have, such as a set of images or a document, or only an idea that you put into words.